A parser that assumes every result fits its schema needs a failure path on Claude Opus 5.6. This concerns Messages API code that relies on strict tools or structured outputs and is migrating from Claude Sonnet 5, Claude Sonnet 5.5, or Claude Opus 4.1, 4.5, 4.6, 4.7, 4.8, 5, or 5.5. The schemas themselves need cleaning as well, since nonstandard keywords have to come out of both output schemas and strict tools. One keyword to search for is `nullable`.